**Parent key, grouping by project only, still a 400**

*No tag grouping or tag filters in my request, only project. Parent organization's key. Usage and Cost Analytics API says `400`. What now?*

Check whether one of the organizations that the request reads lacks access to project tags. With a parent organization's key, that condition makes grouping or filtering by project fail with a `400` in this beta feature (header `analytics-usage-cost-2026-08-24`).

To fix it, list the other organizations, the ones with access, in `organization_ids`. The spelling varies:

| Client | Name |
| --- | --- |
| curl | `organization_ids[]` |
| Java | `organizationIds` |
| PHP | `organizationIDs` |
| C# | `OrganizationIds` |
| Go | `OrganizationIDs` |

The API's other rules for parent organizations continue to apply to the narrowed request.